`rmcp` is the crate that provides the Model Context Protocol (MCP) SDK for Rust. It has features for server implementation, for procedural macros and for the stdio transport, which carries messages over standard input and output. The Rust weather server in the MCP "Build an MCP server" tutorial is built on it and declares it in `Cargo.toml` like this:

```toml
rmcp = { version = "3.4", features = ["server", "macros", "transport-io"] }
```